A procurement coordinator at a dental group works with an equipment supplier in a Slack channel that both companies share. He mentions Claude there to ask about an order thread and gets no answer.

That channel is a Slack Connect channel, meaning one his workspace shares with another company. Claude Tag, the Claude app that works in Slack channels, treats these channels differently. Claude replies in a Slack Connect channel only where an Owner or a Claude Tag admin of the Claude organization has turned it on, and even then it works with limited access.

To get replies, he needs to ask one of those people to turn Claude on for the supplier channel. The dental group should first confirm that the channel holds no protected health information, since Claude Tag is not covered by Anthropic's Business Associate Agreement.